`.Value` on a `TextCitation` exposes the specific citation inside the union, which is the type of each `TextBlock.Citations` entry in the Claude API C# SDK. A `switch` on it handles each kind. Five methods offer the alternative: `TryPickCitationCharLocation`, `TryPickCitationPageLocation`, `TryPickCitationContentBlockLocation`, `TryPickCitationsSearchResultLocation` and `TryPickCitationsWebSearchResultLocation`. Only the final two names contain the plural `Citations`.

```csharp
foreach (var citation in text.Citations ?? [])
{
    switch (citation.Value)
    {
        case CitationCharLocation c:
            Console.WriteLine(c.CitedText);
            break;
        case CitationsSearchResultLocation s:
            Console.WriteLine(s.Source);
            break;
    }
}
```